**Must a human click "OK" on each paused tool call in Claude Managed Agents, or may my Rust program make the decision?**

Either design works. In the Anthropic Rust SDK's pattern for streaming Managed Agents session events (beta), the decision comes from `approve`, a function that you write yourself. It receives the tool's name and its input as a `serde_json::Value`. One way to write it is to show those two things to a person and return their answer. The other is to apply a rule of your own to the name and input.

Two limits hold for both designs. If nobody is watching the run, `approve` should deny. It should also never allow every paused call, so a rule that ignores its arguments and always approves is not acceptable.